**A price ladder: one job on five Claude models**

Take a fixed job of 10 million input tokens and 1 million output tokens, and walk down the base prices (quoted per million tokens, input / output). Every model below has a 1M-token context window and 128K maximum output.

**Top rung: Claude Mythos 5.1, $10 / $50.** The job costs $150. Only organizations verified through Anthropic's programs can run it. Routed through the Batch API, which takes 50% off both input and output, the bill drops to $75.

**Claude Fable 5.2, $8 / $40.** The job costs $120. Stepping down here leaves the other listed traits unchanged: adaptive thinking stays always on, effort defaults to `high`, and the reliable knowledge cutoff remains June 2026.

**Claude Opus 5.6, $4 / $20.** The job costs $60. Two things shift at this rung. The reliable knowledge cutoff moves later, to October 2026, and default effort becomes `medium`.

**Claude Sonnet 5.6, $2 / $10.** The job costs $30, with the same October 2026 cutoff and `medium` default as Claude Opus 5.6.

**Bottom rung: Claude Haiku 5.5, from $0.10 / $0.50.** At that starting price the job costs $1.50; the word "from" marks it as the lowest figure. The cutoff is June 2026 and the default is `medium`. Its thinking is labeled "Adaptive" with no "always on", unlike that of Claude Mythos 5.1.

The `high` and `medium` values are what the effort parameter defaults to on the Claude API. Effort steers adaptive thinking, in which the model decides how much to think. All five models have a default and so support the parameter, whereas a Claude model with no default effort value does not. The totals assume equal token counts on each model.